**My Claude API cost estimate and last month's invoice disagree. Wrong prices, I assume?**

Check the conversation shape first. When an estimated baseline diverges from a known monthly Claude API bill, the usual cause is multi-turn history growth. An estimate built from a single turn counts one prompt and one reply, and it misses the way the conversation history grows as turns accumulate. A chat session or agent loop that runs for many turns is where that gap shows up.

This is why the bill is a useful sanity check: compare any estimated baseline with it whenever a monthly figure is known. If the two diverge, redo the estimate across all the turns of a task instead of one request.